An empty panel with no error messages is the first branch in the diagnostic workflow that the Zoom plugin for Claude provides for Zoom Apps SDK problems. The workflow gives a single explanation for it, which is that the app's domain has not been allowlisted. To resolve it, a developer opens the Zoom Marketplace, goes to Feature, chooses Add Allow List and enters the domain.